**Adding video processing tools to a Linux Zoom meeting app**

For video processing, a developer working with the Zoom Meeting SDK on Linux can add four packages: libavformat-dev, libavfilter-dev, libavdevice-dev and ffmpeg. The step is marked optional, so it sits outside the libraries described as required by the SDK. Together these packages make up the FFmpeg entry in the dependency lists of the partner-built Zoom plugin's Linux reference, published in the anthropics/knowledge-work-plugins repository.